Twelve trials out of twelve produced a full cache miss when Anthropic cached a 10,000-token system prompt, sent nothing for 8 minutes, and then sent the next request. That request read no cached tokens and had to write the same prefix a second time. The test, dated October 20, 2026, covered four models with three trials apiece: Claude Haiku 5.5, Claude Sonnet 5.5, Claude Opus 5.5, and Claude Fable 5.1. The setting under test was the Claude API's 5-minute prompt cache duration, left without a refresh.